**Design note: turning a one-time cost analysis into a monthly routine in Claude Cowork**

A first cloud cost anomaly report in Claude Cowork comes from one prompt and one folder of billing files. Four features make the work last.

**A project holds the settings.** Creating a project from the working folder lets your thresholds and known-okay exceptions persist month to month.

**A skill holds the method.** Spend a few minutes telling Claude your rules for the task, for example your tag scheme and the spikes you've already accepted. Then save the work as a skill of your own:

```text
Make what we've done in this task so far into a skill called /cost-anomalies.
```

Review the result, and save it if Claude hasn't. The analysis runs with your standards from then on.

**A scheduled task supplies the timing.** The aim is to have the report waiting before anyone opens the console. Ask Claude to set up a scheduled task, or open Scheduled in the sidebar. One suitable design wakes every Monday at 7am, looks for a new month's billing export in `Infra/cloud-cost`, runs `/cost-anomalies` against it, and writes the report to that month's folder. One constraint applies: if the folder lives on your computer, keep the computer on and awake and leave the Claude desktop app open, or Claude cannot access it.

**Sharing extends the reach.** The schedule handles the closed month. For surprises in between, share `/cost-anomalies` with teammates. Since it knows the tag scheme, the threshold and the accepted spikes, any infra engineer can run the same analysis mid-month when something looks off.